### What do I send Anthropic when no read order works?

**Q:** Local session transcript, Compliance API, no `order` parameter, still `transcript_page_read_limit_exceeded`. Out of ideas. Who do I tell, and what do they need?

**A:** Contact your Anthropic representative and give them the value of the `request-id` response header from the failed call, so log that header when the error arrives. Without `order`, `GET /v1/compliance/apps/sessions/local/{session_id}/messages` already reads oldest first, which is the fallback for this 400 error. Once that direction fails too, another retry is not the fix. Hold on to the pages that you fetched before the failure, mark the session as incomplete in your records, and let the export carry on with the remaining sessions.